**`anthropic-version` and `anthropic-beta` on Get Review Notice**

`anthropic-version` and `anthropic-beta` are the two optional headers of Get Review Notice, the beta Compliance endpoint of the Claude API at `GET /v1/compliance/review/notices/{notice_id}`. The first takes a string, for example `2026-10-21`. The second takes an array of AnthropicBeta values. The endpoint reads one review notice, which is a message from Anthropic to an organization about its review cases or about the organization as a whole.